Lena is building a desktop assistant that runs commands in a sandbox, and she wants certain web requests to pause for her program's decision instead of being allowed or blocked outright. In testing, every such request is simply refused.

She embeds Anthropic's Sandbox Runtime (srt) as a library, and srt relies on two callbacks from library consumers. `network.ruleCallbacks.ask` answers the requests that are asked about, for example a request matching `askRead`, or one to a host in `allowRead` or `allowWrite` that neither list covers. `ruleCallbacks.holds` judges a rule entry's `when`. Without these callbacks, both cases are refused: the request that would be asked about, and the one depending on a `when`.

Lena's fix is to supply `network.ruleCallbacks.ask`, and to add `ruleCallbacks.holds` if any of her entries carry a `when`.